An outcomes researcher needs the inpatient procedure codes that concern the gastrointestinal system, and she has been assembling them one keyword at a time. The `get_by_body_system` tool of Claude's ICD-10 connector gathers them by anatomy. It retrieves ICD-10-PCS procedure codes for a specific anatomical system using the body system character, which is usually the second character of the code. "D" stands for Gastrointestinal and "0" stands for Central Nervous System; in the code 0DTJ4ZZ, for example, the second character is D. With ICD-10 Codes connected, she asks Claude to retrieve procedure codes for body system D. A colleague studying the Central Nervous System would ask for body system 0. The tool covers ICD-10-PCS procedure codes, while diagnosis codes are browsed with `get_by_category`.